`/litigation-legal:matter-workspace none` detaches the user from any active matter in the litigation-legal plugin of Anthropic's claude-for-legal repository. It does so by setting the `Active matter:` line in the practice-level CLAUDE.md, the plugin's practice profile, to `none — practice-level context only`. The `matter-workspace` skill tells Claude to confirm this change with the user.